**Questions and answers: Claude, Trainium2 and distillation in Amazon Bedrock**

**What did Anthropic say it was doing with AWS on December 3, 2024?**
As part of an expanded collaboration between the two companies, Anthropic had started optimizing Claude models for AWS Trainium2, the chip it described as AWS's most advanced for AI. It was also adding support for model distillation in Amazon Bedrock.

**How much computing power was Project Rainier expected to provide?**
Project Rainier was a Trainium2 cluster that Anthropic and AWS were building together. Anthropic said it would deliver more than five times the computing power (in exaflops) used to train the generation of leading Anthropic models that was current in December 2024.

**What does Amazon Bedrock Model Distillation automate?**
It automates the whole process of transferring knowledge from a larger Claude model to a faster, more cost-effective one. First it generates synthetic training data from Claude 3.5 Sonnet. Next it trains and evaluates Claude 3 Haiku. Finally it hosts the distilled model for inference.

**How is that different from traditional fine-tuning?**
As Anthropic described it, traditional fine-tuning requires developers to write training examples by hand and to keep adjusting parameters.

**Which option did Anthropic suggest for which work?**
It matched Claude 3.5 Haiku with latency optimization, powered by Trainium2, to general use cases. Distilled Claude 3 Haiku was matched to high-volume, repetitive use cases.

**Were these options generally available?**
Both were in preview in Amazon Bedrock on the announcement date, and Anthropic told developers to visit the Amazon Bedrock console to begin.